**Claude's MCP client**

Claude's MCP client is the side of Claude that talks to Model Context Protocol (MCP) servers. It implements a subset of the MCP specification rather than all of it. It also has its own callback URL and its own size and timeout limits. On claude.ai and Claude Desktop, for example, a tool result can be about 150,000 characters at most and a tool call times out after 240 seconds, while Claude Code has different, configurable limits.